**As far as I know, the only way to stop Claude Code from fetching feature flags is to switch telemetry off. Is that still right?**

That's out of date. Claude Code 2.1.319 (November 6, 2026) added the `CLAUDE_CODE_DISABLE_FEATURE_FLAGS` environment variable, which stops feature-flag fetching and leaves telemetry on. Every flag then uses its built-in default.

One side effect came in the same release: in auto mode with feature flags or telemetry off, calls the server can't check are asked about or denied, with no fallback to the built-in classifier. Set `CLAUDE_CODE_AUTO_MODE_SERVER=0` to keep using that classifier. Bedrock, Vertex and Foundry were unchanged by that auto mode change.